**Scoping a Sign in with Claude ticket**

*I'm estimating the work. Is it "redirect out, read the user off the callback, done"?*

There's more to it, because the callback carries a one-time code and no user identity. In Sign in with Claude (beta), your back end performs five steps on every click of the sign-in button:

1. Redirect the browser to `auth.claude.com` with a Proof Key for Code Exchange (PKCE) code challenge, the hash of a random code verifier that you keep.
2. When the browser delivers the callback, check its `state` and `iss` values.
3. Send the code and the code verifier to `auth.claude.com`, which returns an ID token.
4. Validate that ID token.
5. Create the user's account, or link an existing one.

The user signs in to Claude and approves your app between steps 1 and 2.